**Role says "Always allow," organization tool policy says "Always allow," but "Allow for all tasks" is still grayed out in Cowork. Is this a bug?**

It isn't. For Claude Enterprise organizations, Cowork has a separate organization setting called Allow "Always allow" for connector tools. It gates write-capable connector tools and is off by default. Until it's turned on, "Allow for all tasks" stays grayed out regardless of custom role grants and tool policies, and previously saved always-allow preferences aren't honored.

Read-only tools are exempt only when the connector annotates them as read-only. Most custom connectors don't, so their tools are gated too until the setting is on.